**As a Go developer I'd rather compile tools myself. Which module path builds the `ant` CLI, and is any recent Go release good enough?**

You need Go 1.26.11 or later, so check your toolchain first. Then install Anthropic's `ant` CLI for the Claude API from source, noting the `v2` segment in the path:

```bash
go install github.com/anthropics/anthropic-cli/v2/cmd/ant@latest
```

The resulting binary lands in `$(go env GOPATH)/bin`. That directory has to be on your `PATH`, the list of directories your shell searches for commands. If it isn't there already, add it:

```bash
export PATH="$PATH:$(go env GOPATH)/bin"
```

Developers whose `PATH` already includes that directory can skip the second command.